**Q: I've used the Drive API for years, and my rule for shared drives is to put `supportsAllDrives=true` on every call and be done. Does that cover it?**

Not quite, for two reasons given in the Google Drive API v3 reference in the google-drive-api skill of Anthropic's claude-tag-plugins repository. First, `files.list` (`GET /files`) inside a shared drive takes four params together: `driveId`, `corpora=drive`, `includeItemsFromAllDrives=true` and `supportsAllDrives=true`.

```
GET https://www.googleapis.com/drive/v3/files?driveId={driveId}&corpora=drive&includeItemsFromAllDrives=true&supportsAllDrives=true
```

Second, not every per-file call accepts the parameter. Pass `supportsAllDrives=true` on get, update, copy, delete and download. `files.export`, which converts a Google Workspace file to another format, does not take it.